**Four tickets, four setups: routing a morning's backlog to Claude Opus 5**

Claude Opus 5 is built for complex agentic coding and enterprise work, with particular strength in long-horizon agentic tasks. The tickets below show how the setup changes with the job. Effort, the parameter that sets how much the model thinks, starts at its default of `high` and moves according to the team's own evals.

**Ticket 1: fix a date format in one function.** Claude Opus 5 performs well on single-turn edits, although its advantage over prior models is smaller on easy work. This is a candidate for `low` or `medium`, which give strong quality at a fraction of the tokens and latency of higher settings.

**Ticket 2: replace the shipping-rate module across the codebase.** Larger refactors, multifile features and end-to-end feature work are the model's strongest area. Write out the whole specification first, then let it run; it completes the task rather than handing back placeholders. Demanding coding of this kind warrants stepping up to `xhigh`.

**Ticket 3: reproduce a designer's pricing page from an image.** UI and frontend visual replication is a Claude Opus 5 strength, along with understanding charts, documents and diagrams. Provide tools that let it analyze, crop and visually verify its work iteratively, since these give the strongest results and are more cost-effective than thinking alone. If the prompt contains vision workarounds tuned for an earlier model, re-validate them, because they might no longer be needed.

**Ticket 4: build a budget workbook and a kickoff deck.** Claude Opus 5 generates complex multisheet spreadsheets with non-trivial formulas and produces well-structured slide decks. Any house style or template that the files must follow belongs in the prompt.